Wei builds a PHP application in which Claude calls tools, and some of them, such as a video transcoding job, take a long time to finish. She wrote her own bookkeeping for unfinished jobs and is looking for built-in support.

The feature to look at is async tools, which Anthropic PHP SDK version 1.19.0 added on 2026-12-09. It came with three additions: `status` on tool results, the `wait_20261101` tool, and `capabilities.async_tools`.

Wei also runs part of her workload on Claude Managed Agents. In the same version, Managed Agents gained `async_tools` on both sessions and deployments, and custom tools in Managed Agents gained `permission_policy`. Her project must be on version 1.19.0 or later of the PHP SDK before her code can use any of these names.